Kwame is writing a desktop app in which the agent link opens when a window appears and closes when it is dismissed, so a single `async with` block doesn't suit his code. `ClaudeSDKClient`, the multi-turn conversation class in the Claude Agent SDK for Python, exposes those steps as separate async methods.

`connect(prompt)` opens the connection to Claude; the prompt is optional and may be an initial string or a stream of messages. `query(prompt, session_id="default")` sends a new request in streaming mode, taking either a string or an async iterable of dicts. `disconnect()` ends the connection.

```python
import asyncio
from claude_agent_sdk import ClaudeSDKClient


async def main():
    client = ClaudeSDKClient()
    await client.connect()
    await client.query("Summarize the open TODOs in this project")
    async for message in client.receive_response():
        print(message)
    await client.disconnect()


asyncio.run(main())
```